**Q: I assumed `/plugin install` in Claude Code always installs straight away. Can I look at a plugin first and decide where it gets enabled?**

You can. In a Claude Code terminal session, run the command with only the plugin's name, leaving off the `@marketplace` part, and don't pick an entry from the suggestion list:

```text
/plugin install commit-commands
```

This opens the plugin's details pane, where you review the plugin and then choose a scope (user, project, or local) before it installs. Naming the marketplace or picking a suggestion instead installs at user scope with no confirmation, on v2.1.339 or later.

More than one marketplace can list a plugin under the same name. In that case, check the **Marketplace** row in the pane to see which one you opened.